A gene keeps turning up in Dr. Lindqvist's association results, and she wants context: which tissues express it, whether its variants are tied to disease, and whether cancer data say anything about it.

Claude can consult genomic and health data sources through the ToolUniverse integration. GTEx gives tissue-specific gene expression, and the GWAS Catalog collects genome-wide association studies. ClinVar describes relationships between genetic variation and disease. OMIM stands for Online Mendelian Inheritance in Man, and TCGA supplies cancer genomics data.

ToolUniverse is available as a desktop extension in the Claude Desktop App. After installing it from inside the app, she can give Claude the gene and ask about each angle in turn. The five sources belong to third parties, and ToolUniverse, as an integration platform only, bears no responsibility for their accuracy, completeness, or continued availability.